**ToolUniverse and the people it serves**

ToolUniverse is an ecosystem for building AI scientists, meaning AI agents that work with researchers to generate hypotheses, turn them into executable research plans, run scientific tools and keep analyses up to date. Its integration with Claude, the ToolUniverse MCP, puts a library of 600+ vetted scientific tools within Claude's reach. It is delivered as a desktop extension in the Claude Desktop App and relies on Claude's ability to use local connectors through such an extension.

Academic researchers, pharmaceutical and biotech companies and healthcare organizations are among the intended users. Two further groups show how wide the range is.

Data scientists, ML engineers, and platform and infrastructure engineers get three things from the integration. They can use domain-specific tools with no custom development, they can prototype AI agents for science rapidly, and they can bring scientific data into their ML workflows.

Government and regulatory agencies are served on different goals: enhanced regulatory decision-making, improved adverse event analysis, accelerated drug approval processes and comprehensive safety monitoring. The FDA databases reachable through ToolUniverse are close to this work, as they cover drug approval, prescribing information, adverse events, indications and contraindications, and drug interactions.

All of these groups have the same access to ToolUniverse's features. The project is released as open source under the Apache License 2.0, which makes every feature free to access, and its code is published on GitHub. Rights to the third-party data and services remain with their original owners.